# Questions from skill authors submitting to the Claude plugin directory

**Does the capitalization of my skill file matter?**
Yes. The directory's checks block a plugin whose component folders or files aren't spelled and capitalized as Claude Code expects. Write `skills/`, `hooks/`, and `SKILL.md` exactly.

**My skill has no `description`. Is the plugin blocked?**
No, that gives a warning, and so does a file with no front matter. The blocking cases are YAML front matter that doesn't parse and a `description` that isn't a single text value, such as a list. Command and agent files follow the same rule.

**A `` !`…` `` line in my skill calls `uvx`. What should I change?**
For an organization with Verified status, the scan refuses a new plugin, or an update, that adds a Python package run or installed this way, and `pip install` counts too. In the plugin folder's root, run `uv init --bare` and `uv add <package>==1.2.3`, then commit `pyproject.toml` and `uv.lock`. Start your own script with `uv run` and these options in order, where `${CLAUDE_PLUGIN_ROOT}` is the installation directory that Claude Code sets:

```bash
uv run --directory ${CLAUDE_PLUGIN_ROOT} --project ${CLAUDE_PLUGIN_ROOT} --frozen --isolated --no-dev --no-build --no-config --no-python-downloads ${CLAUDE_PLUGIN_ROOT}/script.py
```

**Can a command point at a file in my plugin's `node_modules`?**
The scan flags that as **Installs code in a way the directory can’t check**. Either copy the file into the plugin or run `npx -y <package>@1.2.3`, matching the version in `package-lock.json`.

**`SKILL.md` tells Claude to run a Python script. Is it held as a script the validator couldn't follow?**
A script that `SKILL.md` only tells Claude to run is outside that check. Running the same non-shell file from a `` !`…` `` line, a hook, or an MCP or LSP server command is held for a reviewer as **Scripts the validator couldn’t follow**.